Four research tasks each have a skill for Claude: generating clinical trial protocols, choosing scientific problems, estimating whether a registered trial meets its goal, and validating de novo designed protein binders. The matching skills are Clinical Trial Protocol, Scientific Problem Selection, Clinical Trial Forecast and Binder Gauntlet. Together they make up the list of available skills in anthropics/life-sciences, the Life Sciences Marketplace for Claude Code.